Files in Claude Managed Agents involve upload, mount paths and session resources on the way in. On the way out, the outputs of a session can be listed and downloaded. Code from GitHub uses a dedicated resource named `github_repository`. That integration supports multi-repo mounting, so more than one repository can be mounted, and it covers token rotation too.